**Q: We're about to run our MCP working group's first formal vote. How many people need to take part, what margin passes, and does a Core Maintainer's comment override the result?**

Quorum for a formal vote in a Model Context Protocol (MCP) working group is 50% of active WG Members, the sustained contributors who hold that group-level tier. The passing threshold depends on the subject. Routine matters pass by simple majority, while scope changes need a two-thirds majority.

A Core Maintainer's feedback is advisory unless it is explicitly stated as binding, so an ordinary comment informs the vote without deciding it. Whatever the outcome, every vote is documented with its rationale.